**I'm new to this. In Anthropic's agent playbook, the first two phases are basically where you write the prototype, right?**

No, the prototype comes in Phase 3. In the playbook from Anthropic's forward deployed engineering (FDE) team, the first two phases cover deciding and designing. Phase 1, Prioritize the use case, settles three questions: whether the work is agent-shaped (meaning it uses model reasoning and gives the business real impact), whether it is worth building, and whether the organization is ready to build it. Phase 2, Discover and design, runs discovery on how the work is done today and then designs the agent architecture, the agent platform, and the acceptance criteria.